An escape room booking system has signed a new player in with Claude, created the account and collected a click on allow. Its developer is now staring at two `state` values and two redirect addresses, unsure which pair ends the connector flow.

The last redirect answers Claude's request, the authorization request that Claude sent to the booking system's server at the start. The server redirects to that request's `redirect_uri` with its own authorization code and the `state` that Claude sent. The random value that the server used as `state` in its sign-in request to `auth.claude.com` isn't the one to return. The redirect happens only if the server saved Claude's request less than 30 minutes ago, and it uses status 302 or 303. Signing in with Claude is a beta service, so details can change.